**I keep flipping between my development environment and Notion all day, and it's wearing me down. If I add the Notion plugin to Claude Code, can I actually change things in Notion, or is it read-only?**

You can both read and write. On the reading side, the Notion plugin for Claude Code searches across your entire Notion workspace and retrieves pages and databases. On the writing side, it creates new documents, updates content that already exists, and manages database rows. According to the plugin's listing in the Claude marketplace, all of this happens without leaving your development environment, which is the switching you describe.